A wedding planning platform's developer finishes a seating-chart add-on for Claude, uploads it, and turns it on straight away. The response claims that the add-on she just created isn't available, and she starts checking for a typo in its ID.

The add-on is a plugin, added to a Bundle through the Claude Tag API (beta, Claude Enterprise organizations only). The response has status `400`, the code `plugin_not_available` and this message:

```text
plugin_ids: names a Plugin that is not available to the organization
```

Timing matters here. When the error comes right after an upload, the step to take is a retry once the plugin's content scan has finished. More broadly, the code means that an added ID names no plugin the organization can add. If the retry also fails, she checks every ID in `error.details.plugin_ids` against the conditions for adding plugins.